Definely's MCP server, offered through the Definely plugin in the Claude marketplace, is described in its listing as giving "AI assistants live, deterministic access to contract structure". The two qualities the listing attaches to that access are that it is live and that it is deterministic, and the thing being accessed is the structure of a contract. The description is the listing's own claim about the product, which is aimed at legal teams.